**Q: Do I have to hand-write the well-known route that tells clients about my MCP server's authorization setup? I'm on Express.**

No. The Model Context Protocol (MCP) TypeScript SDK provides `mcpAuthMetadataRouter` in `@modelcontextprotocol/express`. It serves the Protected Resource Metadata (PRM) document, which a client fetches to learn the server's authorization servers and supported scopes. For a server at `http://localhost:3000/mcp`, the document is served at `/.well-known/oauth-protected-resource/mcp`.

```typescript
app.use(
  mcpAuthMetadataRouter({
    oauthMetadata,
    resourceServerUrl: MCP_SERVER_URL,
    scopesSupported: ["mcp:tools"],
  }),
);
```

`oauthMetadata` is the metadata you fetched from your authorization server, and `MCP_SERVER_URL` is a `URL` object for the address that clients connect to. The router also mirrors the authorization server metadata, which helps older clients that look for it on the MCP server.